# Why a 30 MiB file needs about 40 MiB

An engineer at a real estate group set her inspection service's body limit equal to the largest brochure that staff can upload to Claude. The biggest brochures still bounce.

Her service handles Inference hooks, through which Anthropic asks a Claude Enterprise organization's server to allow or deny requests. File checks (beta) send file frames, and with **Send file content** on, the file travels as base64. A frame with content comes out about a third larger than the file. At the default size limit of 30 MiB, it can reach about 40 MiB. A file frame without content is small.

An Owner can lower **Largest file size (MB)** to keep file frames within the server's limit. That setting leaves prompt frames, which carry the conversation transcript, as large as before. Accepting bodies up to 64 MiB, the ceiling for any frame, covers both kinds.